Activity counts fetched for a recent day can shift by a few percent when fetched again a few days later, and a request for a too-recent date returns an error naming the latest day that is available. Both behaviors reflect how fresh the data is: it typically lags by 1 day, with the exact lag varying by query. They apply to the Claude API's beta Get Activity Summaries endpoint, `GET /v1/organizations/analytics/summaries`, available on Claude Enterprise plans with a `read:analytics` key.